A paralegal newly moved to a vendor contracts team has never read the pages of an agreement that deal with handling information about people, and she would like a checklist to learn from.

Anthropic's legal plugin, in the knowledge-work-plugins repository, has one inside its /review-contract skill. For data protection clauses, the skill tells Claude to check whether a Data Processing Agreement/Addendum (DPA) is required and how the parties are classified as data controller or data processor. It covers sub-processor rights and notification obligations, along with data deletion or return obligations on termination. Claude also reviews data security requirements and audit rights, and purpose limitation for data processing. Each clause is assessed against the organization's playbook of standard positions, or against generic commercial standards if none is configured. The skill does not provide legal advice, and a qualified legal professional should review its analysis.